**Manual vs. Accept edits in the Claude desktop app's Code tab: what's the difference?**

Both are permission modes, the Claude Code Desktop setting for how much Claude can do without your approval. They differ in who signs off on file edits.

With **Manual**, Claude asks before editing files or running commands. You see a diff showing exactly what will change, plus buttons to approve or decline each change, and Claude waits for you before applying it.

With **Accept edits**, Claude auto-accepts file edits for faster iteration. The changes are applied, and an indicator such as `+12 -1` appears so you can review them afterward in the diff view.

Pick Manual to approve each edit beforehand, or Accept edits to move faster and review later.